Channel removal in the Claude Tag API (beta, available to Claude Enterprise organizations only) takes a Slack channel out of Claude Tag, and in most organizations it needs Claude to be off in that channel beforehand. One group is exempt. An organization with a restricted compliance configuration, such as zero data retention, can't turn Claude off through the API, so its request removes the channel even while Claude is on. The exemption concerns only the on/off requirement: group direct messages and channels with certain owner-managed settings still return `400` for every organization.